**Where to take a question about your data at work**

A lab technician uses Claude on his institute's Enterprise plan to tidy up equipment notes. Out of curiosity he wonders who else at the institute might be able to see those chats, and he is about to post the question on a public forum.

A closer contact exists. Members of Claude for Work, which covers the Team and Enterprise plans, are encouraged to bring questions about data privacy in their account to their organization's account owner or owners.

This fits how the plan is arranged. The organization's designated Primary Owner manages each Work account and its data, and can request data exports that may contain conversations with Claude, uploaded files and usage patterns. The technician should send his question to the institute's account owner or owners.